A recipe app has a hand-written HTTP layer that talks to the Claude API. Its developer must now route calls through a Google Cloud project and would like to keep the code that builds request bodies.

Claude Models on Google Cloud (Anthropic managed) fits that goal. It exposes Claude API endpoints (`/v1/{endpoint}`) and keeps the Claude API request format: `model` stays in the request body, and the version travels in an `anthropic-version` header.

The other offering, Claude Models on Google Cloud (Google managed), would need changes to that layer. It uses the prediction endpoints of Google Cloud's Agent Platform, and the two values change places:

| Value | Anthropic managed | Google managed |
| --- | --- | --- |
| Model | `model` in the body | `model` in the URL |
| Version | `anthropic-version` header | `anthropic_version` in the body |

Note the spelling: the header has a hyphen, and the body field has an underscore.